**Who invoked a browser tool call?**

A browser action in the Claude Messages API, such as `navigate` or `read_console`, can be invoked by the model itself or by a server tool acting on the model's behalf. To learn which of the two was responsible for a given call, look at the tool use block that represents it. Beside `id`, `input`, `name` and `toolset_name`, the block records the invoking party in a field named `caller`, whose type is `ToolUseCaller`.

```
BrowserReadConsoleToolUseBlock
  caller: ToolUseCaller
  name: "read_console"
```